**Where the infringement-triage memo is filed: a how-to**

The `/infringement-triage` skill belongs to the ip-legal (IP Counsel) plugin in Anthropic's claude-for-legal repository. It produces a triage memo, a list of flagged factors on possible trademark, copyright, patent or trade secret infringement. Its instructions to Claude for filing and closing that memo run as follows.

**1. Choose the folder.** If matter workspaces are enabled and a matter is active, the memo goes into that matter's outputs folder:

```
~/.claude/plugins/config/claude-for-legal/ip-legal/matters/<matter-slug>/outputs/infringe-<mode>-<subject-slug>-YYYY-MM-DD.md
```

In every other case it goes into the plugin's general outputs folder, and Claude is told to surface the path:

```
~/.claude/plugins/config/claude-for-legal/ip-legal/outputs/infringe-<mode>-<subject-slug>-YYYY-MM-DD.md
```

The filename pattern is identical in both locations. The mode is the type of right being triaged.

**2. Log the work.** With an active matter, Claude is to add a single line to the matter's `history.md` file. The step is conditional on a matter being active.

**3. Keep the memo away from the other side.** Quoting outputs to counterparties appears on the skill's list of things it does not do. The skill notes that the output is privileged if the work-product header applies; that header is taken from the `## Outputs` section of the plugin's CLAUDE.md and placed at the top of the memo.

**4. Finish with options.** The same `## Outputs` section defines a next-steps decision tree, and Claude is instructed to end with it. Its five default branches are draft the X, escalate, get more facts, watch and wait, and something else. Claude should adapt them to what this particular triage produced, because the defaults are "a starting point, not a lock-in." The lawyer picks the branch.